# Runbook: operating a price-checking subagent on Claude Haiku 5.5

**What it does.** An orchestrator hands this subagent a list of product pages, and the subagent visits them and reports prices. It runs on Claude Haiku 5.5, a model designed for high-volume, latency-sensitive work. Subagent tasks are a typical fit, as are classification, routing, and extraction.

**Tools.** The browser use tool is available, new with Claude Haiku 5.5, and its arrival forces no change to existing code. The desktop steps used `computer_20250124` on Claude Haiku 4.5. That version fails with an error on Claude Haiku 5.5.

| Deployment | Tool version to configure |
| --- | --- |
| General replacement | `computer_toolset_20260801` |
| Amazon Bedrock | `computer_toolset_20260801` or `computer_20251124` |

**Alert: a run ends with `stop_reason: "refusal"`.** A safety classifier declined the request, something new on Claude Haiku 5.5. No server-side fallback is available, so the orchestrator's own code has to deal with the outcome, for example by marking the item as skipped. Also confirm that the prompt contains no instruction asking the model to write its reasoning. Such instructions should be removed.

**Alert: input tokens climb with every step.** This is expected in a long loop. Claude Haiku 5.5 carries forward thinking blocks from all previous assistant turns, whereas Claude Haiku 4.5 kept just the most recent turn's. Use thinking block clearing to drop the older blocks.

**Request: give the loop a budget the model knows about.** Context awareness tags aren't injected on Claude Haiku 5.5, unlike on Claude Haiku 4.5. Task budgets, a beta feature, hand the model an explicit budget for an agentic loop.